**Q: Two oddities with my Claude Code plugin's monitor: it never fires in my `-p` script, and it kept running after I disabled the plugin. Bugs?**

Both are expected behavior. A monitor is a background shell command whose printed output reaches Claude as notifications, and plugin monitors don't start in non-interactive mode with the `-p` flag. To see yours work, use an interactive session. As for disabling: turning a plugin off partway through a session doesn't make Claude Code stop monitors that are already running. They continue until the session ends, and they stop at that point. If you need a running monitor gone after disabling its plugin, end the session.